A snack manufacturer on Claude Enterprise keeps a prompt cookbook for its staff. Lab researchers and the finance team send in screenshots of their best sessions, and an intern sorts them by app.

The Compliance API local session endpoints, which return transcripts of sessions on users' machines, can feed the cookbook. On August 26, 2026, they added Claude Science sessions and Claude for Microsoft 365 sessions in Excel, PowerPoint, Word, and Outlook. The addition was in beta for Claude Enterprise organizations and worked with the existing Compliance Access Key and the `read:compliance_user_data` scope.

The `product_surface` value does the sorting. Claude Science uses the exact value `claude_science`, while Microsoft 365 values begin with `office_agents` and call for a prefix match:

```python
def chapter(product_surface):
    if product_surface == "claude_science":
        return "lab"
    if product_surface.startswith("office_agents"):
        return "office"
    return "misc"
```